Anyone writing a custom driver, the code that operates the browser for the Anthropic SDK browser toolset (beta), can look at sample code first. One sample drives Chromium over CDP, the Chrome DevTools Protocol, and comes in Python and TypeScript versions. Treat it as an illustration, since it is not production code. You'll find it in the claude-quickstarts repository, under `browser-toolset`.